One conversation, one state object: that is the rule when the Anthropic Ruby SDK retries refusals itself through `Anthropic::BetaRefusalFallbackMiddleware`, a beta option for providers with no server-side fallbacks. All `client.beta.messages` calls in a conversation send the same object under the `fallback_state` key of `request_options:`, and a new conversation gets a fresh one. The object comes from `Anthropic::BetaFallbackState.new`.

```ruby
state = Anthropic::BetaFallbackState.new

[first_turn_messages, second_turn_messages].each do |messages|
  client.beta.messages.create(
    model: provider_model_id, # this provider's model ID
    max_tokens: 16000,
    messages: messages,
    request_options: {fallback_state: state}
  )
end
```